**Q: We manage Claude Desktop on 3P through the Enterprise Admin Console, so as I recall our app never fetches the model catalog. Still right?**

That held only before version 20.10192.0. In Claude Desktop 20.10192.0 or later, an app that gets its configuration from the Enterprise Admin Console also fetches the model catalog, the signed list from `downloads.claude.ai` that labels the model picker. The console offers no way to turn the fetch off or to use a mirror.

Your own settings still win: whatever the console says about a model takes priority over the catalog. Organizations running Claude Desktop on third-party (3P) without the Enterprise Admin Console have more control here, because they can turn the fetch off or use a mirror.